Every Friday, a developer at a freight company opens fifty shipping confirmations and compares them by eye with the tracking number, weight and carrier that Claude extracted. He is considering paying for a second model call to do the comparing.

Code can do this grading. A programmatic check tests an output by exact match, contains-substring, JSON validation against a schema, a label from a fixed set, compilation, or a passing test. It is deterministic and free. It suits constrained outputs (a number, a closed-set label, structured data, a pass/fail), because there the check measures the answer and not the phrasing. Exact match covers his weights and tracking numbers, and the carrier is a label from a fixed list.

The same app also writes delay notices to customers. Those are free-form prose with many valid phrasings, so a programmatic check would be brittle, and a model judge should grade them instead.